**How to check disabled platforms and enable Arbitrum in TRES Finance**

The tres-settings-management skill, part of the TRES Finance plugin for Claude Code, lets users view and change configuration through the TRES MCP GraphQL API. A platform, in TRES terms, is a blockchain or exchange such as Ethereum or Arbitrum. The steps below are the ones the skill gives Claude.

*Listing what is switched off.* When someone asks which platforms are disabled, Claude is to run one query:

```graphql
admin { disabledPlatforms }
```

The answer should be presented as a clean list. If there are many results, the list is grouped by chain family.

*Turning Arbitrum on.* This workflow begins with the same query and then adds an approval step before anything changes:

1. Query `admin { disabledPlatforms }` and confirm that ARBITRUM appears in the list.
2. Show the user the line "ARBITRUM: Disabled → Enabled".
3. Ask for approval.
4. Execute the mutation only after that:

```graphql
setPlatformCollectionStatus(platformCollectionStatuses: [{platform: ARBITRUM, enabled: true}])
```

For simple enabling and disabling, the skill specifies `setPlatformCollectionStatus`, not `setPlatformSettings`. Setting `enabled: true` means the platform will be collected in commits (FULL).

*If access is refused.* According to the skill's error table, a 403 or "Permission denied" response means the user does not hold the `admin:*` permission. The listed resolution is to contact the org admin and have access granted.